How many tools does an agent need when one job is slow and another is instant? A developer of pharmacy inventory software wants Claude to run package tests, list packages, and hold on while tests finish.

Async tools on the Claude Messages API fit, with a model that supports them. Anthropic's Python example declares three entries: the slow custom tool first, the quick custom tool second, and the wait tool last.

```python
MAX_WAIT_SECONDS = 600

tools = [
    {
        "name": "run_tests",
        "description": "Run the test suite of one package. A run takes minutes.",
        "input_schema": {
            "type": "object",
            "properties": {
                "package": {"type": "string", "description": "The name of the package"}
            },
            "required": ["package"],
        },
    },
    {
        "name": "list_packages",
        "description": "List the packages in the repository.",
        "input_schema": {"type": "object", "properties": {}},
    },
    {"type": "wait_20261101", "name": "wait", "max_wait_seconds": MAX_WAIT_SECONDS},
]
```

Her loop runs `run_tests` in the background and answers `list_packages` right away, even while tests are running. The third entry has the type `wait_20261101` and a `max_wait_seconds` of 600.